**Pull criterion 7 of the internal-investigation skill**

The internal-investigation skill in Anthropic's claude-for-legal employment-legal plugin ends its list of seven document pull criteria with one about absence. Criterion 7 covers a document type that prior accounts mentioned but that has not yet appeared in the document set. The skill's own example is a meeting brought up in an interview when no calendar invite has been reviewed. Claude is told to log such a case as an evidentiary gap, a record of something that should exist but has not been found, and not as a surfaced document.